**Code review: a `resources/read` result from an MCP server**

The change under review makes a Model Context Protocol (MCP) server, targeting protocol version 2026-07-28, return this incorrect object as the result of `resources/read`:

```json
{
  "contents": {
    "uri": "file:///project/src/main.rs",
    "mimeType": "text/x-rust",
    "text": "fn main() {\n    println!(\"Hello world!\");\n}"
  },
  "cacheScope": "shared"
}
```

**Comment 1: required fields are missing.** The type for this result is `ReadResourceResult`, which requires the string `resultType`, the number `ttlMs`, `cacheScope` and `contents`. The first two are absent. Leaving out `_meta` is fine, because that `ResultMetaObject` is optional, and extra keys would also be accepted.

**Comment 2: `contents` has the wrong shape.** It must be an array whose items are each a `TextResourceContents` or a `BlobResourceContents`. A single file still goes inside brackets.

**Comment 3: `"shared"` is not a valid scope.** `cacheScope` indicates the intended scope of the cached response and accepts only `"public"` or `"private"`, by analogy with HTTP's `Cache-Control: public` and `Cache-Control: private`. The fix below uses `"private"`, which allows caching and reuse only inside the same authorization context. Clients and intermediaries MUST NOT share that cache across authorization contexts, so a request made with a different access token needs a different cache.

**Suggested replacement:**

```json
{
  "resultType": "complete",
  "contents": [
    {
      "uri": "file:///project/src/main.rs",
      "mimeType": "text/x-rust",
      "text": "fn main() {\n    println!(\"Hello world!\");\n}"
    }
  ],
  "ttlMs": 60000,
  "cacheScope": "private"
}
```

This version carries all four required fields and offers the client a freshness period of 60000 milliseconds.